Previewing a search for B2B contacts or companies costs nothing, while enriching contacts, running a reverse email lookup or exporting a search draws down a credit balance. That is how charging works in FullEnrich, a plugin in the Claude marketplace for finding prospects and adding work emails and phone numbers to them. Anyone who wants to use the plugin must have a FullEnrich account.